**Q: All our inference runs on Amazon Bedrock. How do we get Anthropic's ZDR eligibility list, and how often may we pull it?**

The beta requests for the zero data retention (ZDR) eligibility list work only on the Claude API. A company on Bedrock or any other cloud platform sends them from its organization on the Claude API. If you can't use the API, your account team can send the list as a file; ask for the version's ID along with it.

Download the file once per version and reuse it for all the customers you check, not once per customer. Your organization can download up to five times a minute. Past that, the request returns a 429 error, and you should wait 60 seconds.